**`max_content_tokens` on a `web_fetch` entry**

`max_content_tokens` takes a positive integer and applies only to `web_fetch` in Claude Managed Agents (beta header `managed-agents-2026-04-01`). The value is a cap on the amount of fetched page content that is included in the context. Java and PHP spell the field `maxContentTokens`, while C# and Go spell it `MaxContentTokens`. This Python SDK call sets it to 20,000:

```python
agent = client.beta.agents.create(
    name="Page Reader",
    model="claude-opus-5-6",
    tools=[
        {
            "type": "agent_toolset_20260401",
            "configs": [{"name": "web_fetch", "max_content_tokens": 20_000}],
        }
    ],
)
```